**If I block the write tools in Claude Desktop's config, that takes away the user's write access to Microsoft 365 through the connector, right?**

Only on devices that have the block. In Claude Desktop on 3P, you block the remote Microsoft 365 connector's write tools by setting each one to `"blocked"` in the `toolPolicy` of the `m365` entry in `managedMcpServers`, part of the managed configuration. Anthropic's Microsoft 365 connector security guide lists every write tool's name and the scope it needs.

The scopes approved in Microsoft Entra stay exactly as they were, so the same person can still take write actions from a device without the block. To limit the account itself, add an Entra control, such as revoking the write scopes or granting them per user. FedRAMP and GovCloud customers should ask their Anthropic representative about write actions.